Legal work ranges from a single research question to custom software that triages contracts, and Anthropic matches that range with five forms of Claude. Its guide for the legal industry assigns chat-based drafting to Claude Chat, cross-app matter work to Claude Cowork, in-place redlining to Claude for Microsoft 365, custom application building to the Claude Platform, and hosted agents to Claude Managed Agents. The first three are aimed at all legal staff, while the last two mainly serve engineering and platform teams.